Priya runs the on-call rotation for a small payments team, and she spends much of her week trying to see what her company's running systems are doing. She already uses Claude and wonders whether its marketplace offers an add-on for that kind of work. She also wants to know who built such an add-on before she suggests it to colleagues.

One listing that matches her search is MCP Instana Server, a plugin in the Claude marketplace. Its description reads "MCP Instana Server for Observability," and the maker is given as the MCP Instana Team. The developer tier shown is Verified, which means the plugin comes from a developer whose identity Anthropic has verified. That label answers her question about the developer's identity. To get the plugin, Priya would use the listing's "Add to Claude" link, which opens in a new tab.